**How-to: build a terminal chat loop on the Claude API with the Python SDK**

A command-line chat program has to own its history. The Claude Messages API keeps no state between requests, so unless a message thread is used, each call includes the full conversation so far.

```python
import anthropic

client = anthropic.Anthropic()
messages = []

while True:
    user_message = input("> ")
    messages.append({"role": "user", "content": user_message})

    response = client.messages.create(
        model="claude-opus-5-6",
        max_tokens=16000,
        system="You are a helpful assistant.",
        messages=messages,
    )
    print("request:", response._request_id)

    assistant_message = next(
        (b.text for b in response.content if b.type == "text"), ""
    )
    messages.append({"role": "assistant", "content": assistant_message})
    print(assistant_message)
```

1. **Record the input.** The typed line joins `messages` as a `user` entry before the call is made.
2. **Send the whole list.** Type "My name is Alice." and then "What's my name?". The second request holds three entries, and Claude Opus 5.6 can give the name because the first line is among them.
3. **Log the request ID.** `response._request_id` mirrors the `request-id` header and exists on every response object. It is a public property in spite of the underscore, and it is the value to log when reporting a failure to Anthropic.
4. **Pick out the text.** `response.content` is a list of typed blocks. The generator selects the first block whose type is `text`, and `""` is used when no such block exists.
5. **Record the reply.** The text is appended as an `assistant` entry, ready for the next pass.

Storing only text doesn't work with compaction, the beta that summarizes earlier context server-side on Fable / Mythos 5/5.1/5.2, Opus 4.6+ and Sonnet 4.6+. With compaction, append `response.content` so that its blocks are preserved.